On a wedding venue's booking site, the chat widget has one code path: wait for the Claude support chatbot's finished reply, then insert it as a block. The events manager wants couples to see the description of catering packages appear as if someone were typing it.

Streaming produces that effect, and it takes work on both sides of the application:

1. Use the Anthropic Streaming API so that the chatbot supports streaming responses.
2. Set up the front end to handle chunks of text as they come in.
3. Display each chunk upon arrival, which simulates real-time typing.

A fourth step completes the implementation: a mechanism that saves the full response, so a couple who leaves the chat and returns can still view it. If the venue's own HTTP service sits between the browser and Claude, Server-Sent Events (SSE) allow real-time streaming from that server to the client.